**Chat and Code without the virtual machine**

An organization on Claude for Government may want Windows users to have Chat and Code sessions in Claude Desktop with no virtual machine downloaded or started and no **Additional setup needed** card on screen. The trade-off is that Advanced file analysis is absent from Chat, while Code sessions carry on unchanged. This behavior comes from setting **Claude Desktop home** to **Chat only**, and it holds on a current version of the app.